**Could someone paste a complete, working-shape curl call for listing review notices on Claude Platform on AWS? I keep piecing it together from fragments.**

Here is the whole documented command for the beta List Review Notices endpoint, which returns Anthropic's compliance review notices, newest first by default:

```bash
curl https://aws-external-anthropic.$AWS_REGION.api.aws/v1/compliance/review/notices \
    -H 'anthropic-version: 2026-10-21' \
    --aws-sigv4 "aws:amz:$AWS_REGION:aws-external-anthropic" \
    --user "$AWS_ACCESS_KEY_ID:$AWS_SECRET_ACCESS_KEY" \
    -H "x-amz-security-token: $AWS_SESSION_TOKEN" \
    -H "anthropic-workspace-id: $ANTHROPIC_AWS_WORKSPACE_ID"
```

It reads five environment variables: `AWS_REGION`, `AWS_ACCESS_KEY_ID`, `AWS_SECRET_ACCESS_KEY`, `AWS_SESSION_TOKEN` and `ANTHROPIC_AWS_WORKSPACE_ID`. The region is used twice, once in the hostname and once in the SigV4 signing string. The key pair goes to `--user`, while the API version, the session token and the workspace ID are each sent as a header.